Computer use in Claude Cowork lets Claude click, type, and navigate the user's screen directly. It is available on Pro, Max, and Ultra plans. On Team and Enterprise plans, it is in beta and rolling out to organizations gradually. There it doesn't work in tasks started with the "Cowork" option; it works in the new Claude experience, which combines chat and Cowork, once an owner turns it on.